**Worked example: a study route for a help-desk assistant**

Priya can already make requests to the Claude API. She wants to build an assistant that looks up order status and answers questions from a product manual. She picks four consecutive modules from the Claude Academy course "Building with the Claude API" and takes them in course order.

She starts with "Prompt evaluation", because she wants a way to judge her prompts. The module walks through a typical eval (evaluation) workflow, generating test datasets and running the eval. It then presents two grading approaches, one model-based and one code-based.

"Prompt engineering techniques" comes next. Here she studies being clear and direct, being specific, using XML tags to structure a prompt, and supplying examples.

For the order lookup she moves to "Tool use with Claude". The lessons cover tool functions and tool schemas, handling message blocks, and sending tool results. Later lessons deal with multi-turn conversations with tools, using multiple tools and fine-grained tool calling. The module's last two lessons are on the text edit tool and the web search tool, and a 5-minute quiz, the fourth in the course, follows them.

The manual is what sends her to "RAG and Agentic Search", which begins directly after that quiz with "Introducing Retrieval Augmented Generation" (RAG). She works through strategies for chunking text, text embeddings, and the full RAG flow along with its implementation. BM25 lexical search and a multi-index RAG pipeline complete the module.